A controller is closing the quarter for a business that holds crypto. Her list has four items left: freeze the finished period, get balances and gains calculated, produce reports, and push the results to the accounting system.

Each item matches something Claude can do through the Breezing connector, which links Claude to the crypto accounting software Breezing. Claude can lock closed periods. It can start balance calculations and net gain or loss calculations. It can generate token reports and account reports. Finally, it can trigger the sync to her accounting platform; Breezing books journals to Xero, QuickBooks Online and Bexio. These actions run through the same Public API that her team uses behind the Breezing dashboard, and the Breezing listing says Claude asks for confirmation before it writes.